What an agent is called, which model it runs, how it is instructed and which tools it has are all set at creation in Claude Managed Agents (beta). Java code supplies them with `.name(...)`, `.model(...)`, `.system(...)` and `.addTool(...)`, which are methods of the `AgentCreateParams` builder, and sends the result to `client.beta().agents().create(...)`.

```java
var agent = client.beta().agents().create(AgentCreateParams.builder()
    .name("Code Reviewer")
    .model(BetaManagedAgentsModel.of("claude-opus-5-6"))
    .system("You review code changes.")
    .addTool(BetaManagedAgentsAgentToolset20260401Params.builder()
        .addConfig(BetaManagedAgentsWebFetchToolConfigParams.builder().enabled(false).build())
        .addConfig(BetaManagedAgentsWebSearchToolConfigParams.builder().enabled(false).build())
        .build())
    .build());
```

Store the returned agent ID and reuse it for later sessions.